**Linking a usage row to one of your organization's plugins**

Matching analytics to a plugin that the organization owns requires the ID that the Plugins API also uses. The match has limits: a row with no corresponding organization plugin, or one whose ID isn't known, carries null, and the numbers shown for an ID can include activity from other plugins that share the name. In the Claude API's beta `GET /v1/organizations/analytics/plugins` (Get Plugin Usage), that ID is currently found in `organization_plugin_id`, and a later API version will relocate it to `plugin_id`.